Personal Finance in Claude is meant to help users understand their money, and it isn't designed to give investment advice. Anthropic warns that Claude can make mistakes in its answers. For that reason, it advises users to ask which transactions are behind a number and to check important figures with their bank.